Omar, an integration engineer, has been handed a script that manages a Zoom account's barrier policies. It creates them, looks one up, lists them, changes them and removes them, and he needs a permission for each of those actions.

The granular scopes reference in the partner-built Zoom plugin, in Anthropic's knowledge-work-plugins repository, lists the OAuth permission strings (granular scopes) for Zoom's Information Barrier policy endpoints:

- Create: `information_barrier:write:policy`
- Get by ID: `information_barrier:read:policy`
- List: `information_barrier:read:list_policies`
- Update: `information_barrier:update:policy`
- Remove: `information_barrier:delete:policy`

Every scope comes with an `:admin` or `:master` suffix, so a complete string looks like `information_barrier:update:policy:master`. Omar requests all five. Fetching one policy and listing policies are both reads but use different scopes, and creating a policy uses `write` while changing an existing one uses `update`.